**Where new code goes in the Anthropic SDK for TypeScript**

A contributor choosing a directory for new code in `@anthropic-ai/sdk` can follow the placement rules in the CLAUDE.md of anthropic-sdk-typescript. A type that forms part of the public API goes in `src/core/`. Plumbing that only the SDK uses goes in `src/internal/`, and a shared primitive like `sleep` sits under `src/internal/utils/`. Anything added to `src/lib/` becomes public unless it lands in `src/lib/internal/`, which, like `src/internal/`, is blocked by the package's `exports` map.